"Table OR chart, not both" is the rule for showing a company's numbers on the first slide of a strip profile, the dense company profile used in pitch books. Those numbers are revenue, EBITDA, margins, EPS and free cash flow, together with market cap, enterprise value and valuation multiples. They occupy the lower-left quadrant, titled Key Financials, in the layout defined by fsi-strip-profile, a skill within the investment-banking plugin of Anthropic's anthropics/financial-services GitHub repository.